# Code review: a Python handler for custom tool calls in a Managed Agents async tools session

The handler below reads events from a Claude Managed Agents session created with `async_tools={"type": "enabled"}`, replaying the event history after each reconnect.

```python
def handle(event):
    if event.type == "agent.custom_tool_use" and event.evaluated_permission == "allow":
        threading.Thread(target=run, args=(event,)).start()
```

**1. Closed calls get started.** The server can close a call before the client answers, for example when it ends the agent's script that made the call. It writes an error result, which for a custom tool is a `user.custom_tool_result` you never sent, and ignores your later answer. For a subagent's call, a copy of that result usually reaches the primary thread's stream, sometimes ahead of the call's own event. Record results, and skip calls that have one or whose thread has terminated:

```python
if event.type == "user.custom_tool_result":
    closed.add(event.custom_tool_use_id)
```

**2. One check is too few.** Closing a call doesn't stop your thread. Inside `run`, test that `call.id` isn't in `closed` before every step that can't be undone.

**3. Replays start work twice.** Reading the history is correct, because a call can wait on you while the session is `running` and the latest idle might omit it. Keep a `seen` set of handled event IDs. That set is empty after a restart and the history includes answered calls, so consult a record of your own before starting anything.

**4. `closed` doesn't mean "we answered."** Apart from the server, a script can submit a custom tool's result if its calls can use a credential the API accepts for it. A result that precedes yours isn't yours, and a later one can't be attributed from the call ID. Never read membership in `closed` as approval.